**Q: I've written our managed Bash sandboxing policy for Claude Code and I'm nervous about breaking people's workflows. How should I try it out first, and what do I do if some tool stops working?**

Begin with a single test computer for each platform you support. On each one, run the programs your teams really use under the policy, and include any that write to the macOS Keychain.

When a program fails, note the error it produces. Look that error up in Claude Code's "Troubleshoot Bash sandboxing" guide, which points to the setting that addresses it. Then add that setting to your managed settings, the same place the rest of your organization's sandboxing policy lives.